**Q: When the Brand Voice plugin goes looking for our brand materials, does it trust everything it finds equally?**

It does not. The discover-brand skill in Tribe AI's Brand Voice plugin, published in the anthropics/knowledge-work-plugins GitHub repository, has a source-ranking reference that places each discovered item in one of five categories. Every category has a trust weight: AUTHORITATIVE is the baseline at 1.0, OPERATIONAL gets 0.8, CONVERSATIONAL 0.6, CONTEXTUAL 0.3 and STALE 0.1. The weight is multiplied into an item's composite score:

```
ranked_score = final_score × category_trust_weight
```

An official brand book therefore keeps its full score, while a superseded style guide keeps one tenth of it.